A developer is writing the conflict branch of an error handler for a tool that edits Claude Workspaces, and he wants to know how many endpoint-specific cases belong there. The Claude API's beta Update Workspace endpoint, `POST /v1/organizations/workspaces/{workspace_id}`, has three error codes with HTTP status 409: `external_key_changed`, `storage_changed_concurrently` and `workspace_changed_concurrently`. Each arrives as the value of `error.details.error_code` in the response body.

With `storage_changed_concurrently`, another request changed the storage setting while his was running, and his request left it as it is. With `workspace_changed_concurrently`, another request changed the Workspace, the setting named in `field` was left alone, and `message` says which other changes are in place. For those two codes, he reads the Workspace and sends the request again if he still wants the change.